The Claude API host, `https://api.anthropic.com`, handles two kinds of traffic from a Claude Platform OAuth (beta) app: user profile requests and requests that bill a customer. Neither kind goes to `auth.claude.com`, which serves the OAuth endpoints for authorization, pushed authorization requests, tokens and revocation. An integration therefore talks to two hosts, one for the OAuth flow itself and one for Claude API calls.